Hand-assembled URLs and headers fill the Python prototype of a climbing gym's route-naming bot. Its developer holds an API key from a Claude deployment in Microsoft Foundry and would prefer a proper client library.

The `anthropic` package, installed with `pip install -U "anthropic"`, includes one: the `AnthropicFoundry` class. For API key authentication it takes the key and the Foundry resource name, and requests go through `client.messages.create`.

```python
import os
from anthropic import AnthropicFoundry

client = AnthropicFoundry(
    api_key=os.environ.get("ANTHROPIC_FOUNDRY_API_KEY"),
    resource="example-resource",
)

message = client.messages.create(
    model="claude-opus-5-6",
    max_tokens=1024,
    messages=[{"role": "user", "content": "Suggest names for a steep overhang route."}],
)
print(message.content)
```

Replace `example-resource` with the real resource name. The `model` value is the deployment name, which here is the default for a Claude Opus 5.6 deployment, so a custom name goes in its place. The key stays out of version control.